A user might report that the export button does nothing. To test a repair agent running on the Claude API, a complaint at that level is the right amount to put in the eval prompt, and the agent should locate the relevant logs, tests and files itself. Adding the file, the failing test name or the log line turns a search task into a reading task, so the score stops reflecting the ability to find a clue. Claude Platform's eval health checklist labels this task design check "symptom, not investigation."